# Token trimming on Claude Platform: two families of levers

An agent built on the Claude API resends a great deal of material with each request, and in most agent requests some of those tokens have no influence on the answer. Removing them rarely lowers output quality. The ways to remove them fall into two families.

**Input trimming** limits what enters the context in the first place:

- *Dynamic filtering*, part of the web fetch tool, keeps boilerplate out of the pages that Claude fetches.
- *Image resizing* brings vision inputs to an appropriate size.
- *Tool search with deferred loading* loads a tool's definition only when it is needed.
- *Programmatic tool calling* has Claude run several tool calls from code, so the context receives the filtered result alone. Its reported result on agentic search benchmarks is 24% fewer input tokens together with a higher score.

**Context lifecycle management** limits what stays in the context as a session grows:

- *Context editing* clears tool results that have gone stale.
- *Automatic compaction*, governed by a threshold, keeps a long loop from carrying its entire history forward.

The lifecycle levers pay only when a session runs long enough to need them. Input trimming helped at both session lengths that Anthropic tested. On an earlier Claude model with prompt caching on, an issue-triage agent worked through 20 real bug reports with screenshots, and through a variant with 2.6 times the tokens. Image resizing and tool search reduced the cost of both runs further.

None of these levers acts in isolation. They interact with one another and with the prompt cache, which is a byte-exact match on the request's prefix, and some did not save money when measured. Evaluate each by its net effect on cost, and after every change run cache diagnostics to check that the cached prefix is still intact.